The validation gate of the tres-rollup-rules skill, part of the TRES Finance plugin for Claude Code, has Claude walk through its candidate rollup rules one at a time. For each candidate it runs three checks from the `tres-rollup-review` skill: Check 1, which is one `subTransactionRollupRulePreview` call, then Check 2 and Check 3. Claude records a verdict of PASS, DROP or FIX for the candidate, along with the exact sub-transaction and parent-transaction counts. Ten candidates therefore produce ten preview calls and ten verdicts.